The `/hookify:list` command in Anthropic's hookify plugin (claude-plugins-official repository) gives Claude the same routine for every rule file it finds. Claude is told to open the file with the Read tool, then pull four fields from the frontmatter, the YAML metadata at the top of the file: `name`, `enabled`, `event` and `pattern`. It also takes a preview of the rule's message, limited to the first 100 characters.